An immigration clinic student named Mateo has just hung up after a ten-minute call with his client. He knows the call needs to be recorded, and he asks a classmate how the record gets written.

The Claude for Law School Clinics plugin (legal-clinic), published in Anthropic's anthropics/claude-for-legal repository, has a command for this:

```
/legal-clinic:client-comms-log
```

This command produces the `log.md` files in the plugin's `client-comms/` folder and appends to them. Each `log.md` is the running communication log for one case, covering contacts to and from the client. Mateo runs `/legal-clinic:client-comms-log` to get his call into the case's log, and later contacts on the case are appended to the same file by the same command.